A brief overload of the Claude API can cost an agent a job that takes minutes. The sequence goes like this: the SDK client uses up its default 2 retries within seconds, the tool loop ends, and a `finally` block that cleans up stops whatever is still running. Loops built on async tools, which leave slow tool calls running between Messages API requests, are exposed to this failure. Giving the client more retries guards against it, and `max_retries=10` is an example of a suitable setting.